Phases are the named stages into which a Claude Managed Agents workflow (beta) can divide its work. A workflow is a program that an agent writes to run many agents, and one execution of it is a workflow run. "Read the contracts" is an example of a phase name, and a later stage might be "Reconcile the findings." Phase events are how you follow a run's progress.